`usage.list_cost`, the spend at public list rates that a Claude Managed Agents session reports, is the right base for a new cap when the session is paused at its budget. The old `max_list_cost` is a poor base, because consumed cost usually sits a fraction past the old cap by the time of the pause. A new cap must be strictly greater than consumed cost or the update returns a 400. The cap's amount is written in cents.